**How do I dictate a message in a Claude chat? Does it send automatically once I stop talking?**

Click the microphone button in the chat and start speaking. What you say is turned into text in the message box, and you send it yourself by pressing Enter, then read Claude's reply. If you can't find the microphone button, ask Claude how to turn on dictation. These are the steps used in the "Try speaking out loud" lesson of the Claude Academy course AI Fluency for Scientists (beta).